Priya maintains the booking backend at a small travel company. Each time she opens a GitHub pull request, she loses the next hour to it: a test goes red, a colleague leaves three comments, and the main branch moves far enough to cause a conflict. She wants to start her next change instead.

PR Steward is built for this. It is an agent that works on a team's open GitHub pull requests. It pushes commits to address review feedback, and it attempts to fix failing checks and resolve merge conflicts. With PR Steward on, Priya can open the pull request and begin her next piece of work while the agent handles the checks, conflicts, and comments that follow.

The feature is in public beta on Claude's Team and Enterprise plans. An Owner, or someone with the Claude Ship Admin permission in her Claude organization, has to turn it on.